**One of our vault credentials is the environment variable type. What does Terraform tell me about it?**

Look at `auth.environment_variable` on the `anthropic_beta_vault_credential` data source in the Anthropic Terraform provider (public beta). It exposes three read-only attributes.

`secret_name` is a String giving the name of the environment variable. `injection_location` tells you where in the outbound request the secret value is substituted. `networking` tells you which outbound hosts the secret value is substituted on. The last two are nested attributes with fields of their own.

None of the three holds the secret value, since sensitive fields of a vault credential are never returned in responses.